**Routine runs and artifacts in Claude Code 2.1.275**

Scheduled and Run now routine runs received a permission change in Claude Code 2.1.275. For an artifact that the user can edit, these runs now save data to the artifact and republish its page without asking. Three cases were left as they were and still ask: public artifacts, first publishes and deletes.